**Where in the claude-quickstarts repo do the computer use pieces live?**

*A colleague pointed me at github.com/anthropics/claude-quickstarts and I don't know what I'm looking at.*

Open the `computer-use-demo` directory. It holds the computer use reference implementation, a complete working example made of four parts:

- A containerized environment suitable for computer use, defined by the `Dockerfile`.
- Implementations of the computer use tools, under `computer_use_demo/tools`.
- An agent loop in `computer_use_demo/loop.py`, which calls the Claude API and runs the tools.
- A web interface for the container, the loop and the tools.

To see how requests to Claude are made and tool calls get run, read `loop.py`; to see how each action is carried out, read the `tools` directory.